**Experienced with PHP, newer to Managed Agents. Can one agent have both the agent toolset and an MCP toolset? I also want web access off.**

Yes, both go in the agent's `tools` array. With Claude PHP SDK 1.0.0 or later, pass this as `tools` to `$client->beta->agents->create(...)`:

```php
$tools = [
    BetaManagedAgentsAgentToolset20260401Params::with(
        defaultConfig: BetaManagedAgentsAgentToolsetDefaultConfigParams::with(
            permissionPolicy: BetaManagedAgentsAutoPolicy::with(),
        ),
        configs: [
            BetaManagedAgentsWebFetchToolConfigParams::with(enabled: false),
            BetaManagedAgentsWebSearchToolConfigParams::with(enabled: false),
        ],
    ),
    BetaManagedAgentsMCPToolsetParams::with(mcpServerName: 'github'),
];
```

Import each class from `Anthropic\Beta\Agents`. The `defaultConfig` sets the auto permission policy, under which a tool call can pause for your approval. The two `configs` entries disable web fetch and web search. The last item is the MCP toolset, and `'github'` is the name of a server that the agent declares in `mcpServers`.